# Questions and answers on `determination_made_at`

`determination_made_at` is one of three timestamps kept by the `supplier-escape-to-alternate-source` chain in Anthropic's Claude for Manufacturing plugin. It falls between `escape_detected_at`, which marks parts first placed at or past a customer, and `rfq_issued_at`, which marks the request for quotation (RFQ) package going out.

**Which event does it mark?**
It marks the raising of the supplier-caused flag, and the `root-cause-capa` skill writes it on `supplier-caused-flag.md`.

**Why does the skill single it out?**
Of the three stamps, the skill says this is the one that gets dropped, and it alone cannot be reconstructed afterwards.

**What is Claude told to print?**
On every run, the output places this line next to the stamp: "determination_made_at — the middle of the three; this cannot be reconstructed afterwards." Without the line, a later reader would assume the value could be backfilled.

**What is lost if the stamp is missing?**
The two measured segments fold into one number. The second segment, the dead time that the chain actually eliminates, gets buried behind an investigation that legitimately takes weeks.

**How does keeping it help?**
Separate segments keep an improvement legible. In the skill's illustration, a handoff reduced from two weeks to two days remains visible although the investigation still needs a week. A single blended figure would not reveal which half changed.

**Does a raised flag mean the determination is approved?**
It does not. The flag has its own `approval_state`, and `supplier-quote-request` must check the gate. A flag lacking approval is reported as a finding that needs an owner and is not acted on.